Seeing how your AI security server judges real traffic, without blocking a single member, takes two steps in a fixed order in Inference hooks (Claude Enterprise). Under **Failure handling**, first set **Mode** to **Shadow mode**. Then turn on **Enforce verdicts**. Had **Mode** still been **Allow the request** or **Block the request** when enforcement began, a deny from the server would block the request; in shadow mode the verdicts come back and no deny takes effect.